**Generate Diagnostic Report**, under **Help > Troubleshooting** in Claude Desktop, shows which case a user on an LLM gateway ran into when Auto mode got no verdict, meaning no decision from the model provider on an action. The user first selects **Continue** on any card that offers it, then opens the report right away and selects **Export to file**. The report has a gap: a Code session on an SSH host doesn't write its Auto mode lines to it.